Stakeholders at a property-management firm want to see how a Claude-based maintenance-request triager scored, so the developer asks a coding agent to put together a quick `index.html` that loops over the scores.

In the Claude API skill's eval workflow, started with `/claude-api build-eval`, the deliverable is the `report.html` generated by one of the skill's report builders in `shared/evals/report/`: `build-report.mjs` (the full viewer) or `build-report-lite.mjs`. A hand-rolled HTML index is not part of the workflow, and raw JSON is not what the user is shown. If the firm asks for something the report lacks, such as a chart or dashboard, it gets built as an extra page beside the report, never as a replacement. On a machine without `node` or `bun`, the deliverable becomes a markdown table computed from `results.jsonl` plus the trace file paths, still with no hand-rolled HTML.